A procurement officer at a manufacturer pays vendors by invoice, prefers to buy through her company's cloud marketplace, and would like a test period before signing. Among Claude's organization plans, only Enterprise (sales-assisted) fits. Anthropic's pricing page marks invoicing with net terms, AWS Marketplace availability and trials as Yes for that plan, and No for Team and for Enterprise (self-serve).

Three more items are exclusive to the sales-assisted plan: consultation, tiered incentives on committed spend, and customer success support. The last is conditional, since it applies at certain spend thresholds. Her colleague had suggested self-serve Enterprise because it shares the same security and administration features, but it has none of these six items. She chooses the sales-assisted plan for her request.